Why was a given speed-up never run during a measured latency search on a Claude API workload? The search's options table answers in the lever's own row. The change may not apply here, may not be available, or may already be in the baseline (the current setup). It may not have been asked for, or its expected gain may be small. It may be above the cost limit, out of budget, or in need of an eval. Whichever of these eight reasons holds is written with the lever's status, which reads "not tried".